Cutting in on a running Claude Managed Agents (beta) session needs no message text. You post to the same events URL that receives user messages, and the `events` array holds a single object whose one key is `type`. The value to give that key is `user.interrupt`. The raw HTTP request, with its four headers written out for cURL, looks like this:

```bash
curl -X POST https://api.anthropic.com/v1/sessions/$SESSION_ID/events \
  -H "Content-Type: application/json" \
  -H "x-api-key: $ANTHROPIC_API_KEY" \
  -H "anthropic-version: 2026-10-21" \
  -H "anthropic-beta: managed-agents-2026-04-01" \
  -d '{"events": [{"type": "user.interrupt"}]}'
```